`budget` is an optional CreateSession field in Claude Managed Agents (beta) that puts a hard cap on the session's list-priced spend. It has `"type": "limit"` and a `max_list_cost` object containing `amount` and `currency`. The `amount` is a string counted in cents, so `"2500"` means $25.00. The only accepted currency is `USD`.

```json
{
  "budget": {
    "type": "limit",
    "max_list_cost": { "amount": "2500", "currency": "USD" }
  }
}
```